An operations lead at a solar installation company is writing a guide for her team and wants a clear list of the ways an assistant can add or change things in their sales records, as opposed to only reading them.

The Pipedrive connector for Claude lists its tools, the named operations Claude can use against the Pipedrive CRM, and seven of them create or change records:

```
addActivity
addDeal
addNote
addOrganization
addPerson
convertLeadToDeal
updateActivity
```

Five tools begin with `add` and match the record types they name: activities, deals, notes, organisations and people. `convertLeadToDeal` turns a lead into a deal, and `updateActivity` changes an existing activity. Her team does not type these names; they write requests in natural language, and the connector respects each user's existing Pipedrive permissions. The list gives her guide the tool names as the listing shows them.